**Reference: the 12 tools of Shopping by Supraise**

The Shopping by Supraise plugin, listed in the Claude marketplace, gives Claude 12 tools for shopping at major US retailers. They are grouped here by the subject that appears in each name.

| Subject in the name | Tools |
|---|---|
| Catalog | `search_catalog`, `lookup_catalog` |
| Product | `get_product` |
| Cart | `create_cart`, `get_cart`, `update_cart` |
| Checkout | `create_checkout`, `get_checkout`, `update_checkout` |
| Orders | `search_orders` |
| Surprise plan | `create_surprise_plan` |
| Account | `get_account` |

Carts and checkouts each have three tools, with the prefixes `create_`, `get_` and `update_`. Two tools begin with `search_`, one naming the catalog and one naming orders. A single tool, `lookup_catalog`, uses the prefix `lookup_`.

The listing also describes the features in everyday terms. A user can assemble a cart gradually as the conversation with Claude goes on, and can track orders.

Access to these features depends on whether the user has a Supraise account. A search for products runs without one. Four things do require an account: carts, checkouts, orders and gift plans. Someone who has only been searching will therefore need a Supraise account at the point of starting a cart, and anyone who wants to track an order needs one as well.